**Can the Agent SDK credit extend my Claude Code or chat sessions?**

*I hit my limit while working in Claude Code in my IDE. I've barely touched my monthly Agent SDK credit, so can it take over?*

No. The monthly Agent SDK credit, available to eligible Pro, Max, Team, and Enterprise users starting June 15, 2026, doesn't apply to interactive Claude Code in the terminal or an IDE. It also excludes Claude conversations on the web, desktop, or mobile apps, Claude Cowork, and other features that draw from usage credits. Interactive Claude Code and Claude chat keep running on your subscription usage limits, exactly as before. Within Claude Code, the credit covers the non-interactive `claude -p` command and the GitHub Actions integration.